**Q: What deliverables come out of a sox-testing run?**

Step 7, the final output step of the sox-testing skill in Anthropic's knowledge-work-plugins finance plugin, tells Claude to provide six items:

1. A control matrix for the selected area.
2. Sample selections with methodology documentation.
3. Testing workpaper templates with pre-populated test steps.
4. A results documentation template.
5. A deficiency evaluation framework, if exceptions are identified.
6. Suggested remediation actions for any noted deficiencies.

The fifth item is conditional on exceptions turning up, and the sixth addresses deficiencies that were noted. The skill states that it does not provide audit or legal advice, and that all workpapers and assessments should be reviewed by qualified financial professionals before use in audit documentation.